**I assumed the missing `Referer` header was only a Safari thing, and that the Claude iOS app would send it normally for my MCP App. Is that wrong?**

Yes, that assumption is mistaken. The behavior belongs to WebKit on iOS, and it shows up both in Safari and in the Claude iOS app. As part of its tracking prevention, WebKit omits `Referer` on cross-origin subresource requests, which WebKit bugs 206521 and 179053 cover. If your server refuses any request that arrives without a `Referer`, it will reject your MCP App's traffic from iOS devices, even though the identical app loads without trouble on other platforms.